Async tools give Claude API applications an optional method for user-defined tools that are slow. The application answers the call with a `tool_result` block while the tool is still working and sends the tool's output later. Adopting them has a consequence for the application's code: the canonical `while` loop keyed on `stop_reason`, shown here, has to be changed.

```text
while stop_reason == "tool_use": run the tools and continue the conversation
```